A technical writer who also scripts her team's tooling is mirroring a Claude project's files to her laptop. For most projects her script saves each file under a short name like `document.pdf`, but for one project the names come back looking like folder locations.

The Claude Compliance API uses the `filename` field differently depending on the project. In the List project attachments response (`GET /v1/compliance/apps/projects/{project_id}/attachments`), each binary file is a `ProjectFile` object, and its `filename` is ordinarily the file's display name. In a project whose `is_coordinated` is true, `filename` is the file's path from the project's root. For those projects she can treat the value as a relative path and recreate the folder layout locally, instead of expecting a bare name.